At $1 per million input tokens and $5 per million output tokens, `claude-haiku-4-5` was the cheapest of four models in an August 9, 2026 price list. The $2/$10 tier was `claude-sonnet-5`, $5/$25 was `claude-opus-5`, and $10/$50 was `claude-fable-5`. These figures come from the Claude Cookbook's Claude API cost optimization notebook, which hardcodes list prices as of writing. New model releases or the end of introductory pricing may alter them.